# Budget worksheet: 100,000 document summaries a month on the Claude API

A publisher plans 100,000 summary requests per month. Each one has about 2,000 input tokens and is expected to return about 400 output tokens.

**Candidates.** `claude-opus-5-6` is the starting point for most tasks on the Claude API. For production traffic at high volume, the suggested choice shifts to `claude-sonnet-5-6`. This workload is high-volume, so both are priced.

| | `claude-opus-5-6` | `claude-sonnet-5-6` |
|---|---|---|
| Input price per 1M tokens | $4.00 | $2.00 |
| Output price per 1M tokens | $20.00 | $10.00 |
| 200M input tokens | $800 | $400 |
| 40M output tokens | $800 | $400 |
| Monthly total | $1,600 | $800 |

**Why the two cost rows match.** Output is one fifth of the input volume here, yet it costs the same amount. Each output token is priced at five times an input token on both models, and `claude-haiku-5-5` has the same ratio ($0.50 against $0.10).

**Checking the input figure.** The Python SDK can count a sample request's input before it is sent, and multiplying by the per-token price gives a dollar figure:

```python
count_response = client.messages.count_tokens(
    model="claude-opus-5-6", messages=messages, system=system
)
estimated_input_cost = count_response.input_tokens * 0.000004  # $4/1M tokens
```

Two limits apply to that line. The factor `0.000004` encodes the `claude-opus-5-6` input price, so a `claude-sonnet-5-6` estimate needs `0.000002`. The result also leaves out output tokens, which in this worksheet account for half of the bill.

**Decision.** The summaries run on `claude-sonnet-5-6`, and the team's general low-volume work stays on `claude-opus-5-6`.